**Q: A colleague mentioned that our MCP server should "publish a card". What is that, and can I do anything with it from the Inspector's command line?**

They mean a Server Card, defined in SEP-2127. It's a JSON document at `<mcp-url>/server-card` that describes a remote MCP server's URL, headers and protocol versions. For a server at `https://example.com/mcp`, the card lives at `https://example.com/mcp/server-card`.

The MCP Inspector CLI uses cards in two ways. `--server-card <url>` connects to the server that the card describes, and `--method server-card/check` checks how the card is hosted:

```bash
mcp-inspector --cli --server-card https://example.com/mcp/server-card --method tools/list
mcp-inspector --cli --method server-card/check https://example.com/mcp/server-card
```

The first command opens a connection and lists tools. The second prints a report of hosting checks without connecting to the server.